Only one server is currently reachable through the private link of a car rental company's fleet assistant: the one with the tools. The login server must join it, because an IP allowlist keeps Anthropic's back end from calling `/token` and `/register` directly.

In MCP tunnels on Claude Platform (research preview), the proxy's `routes` map decides which internal servers are reachable. Sending OAuth calls through the tunnel begins with an `auth` entry next to the existing MCP entry:

```yaml
routes:
  mcp: http://your-mcp-server:8080
  auth: http://your-auth-server:8080
```

An edit to `routes` must be followed by a proxy restart. On Docker Compose that is `docker compose restart mcp-proxy`; on Helm it is `helm upgrade`. This route is the first of three steps. The discovery metadata of the authorization server and of the MCP server must then be updated to use the tunnel hostname.